An IT administrator at a 400-person insurer needs helpers in each department for the Claude rollout, and so far his list holds only the colleagues who talk loudest about AI. Claude Academy's rollout playbook calls these helpers champions, enthusiastic adopters who drive peer adoption, and suggests better ways to find them.

Usage analytics are a strong signal: Anthropic provides per-user activity data that helps uncover power users early. He can also ask function leads to nominate people. The target ratio is 1 champion per 25–50 users, which for 400 users works out to 8 to 16 champions.

Composition matters too. The group should mix technical and non-technical users from different departments, and it should include sceptics alongside enthusiasts, because a pilot made up entirely of enthusiasts gives false positives.